**A teammate wants to try Claude Fable 5.1 with adaptive thinking, and we're a Microsoft Foundry shop. Does the hosting option matter?**

It does. Foundry comes in two hosting options, and the Claude Fable and Claude Mythos families appear for adaptive thinking only under Microsoft Foundry (hosted on Anthropic). Microsoft Foundry (hosted on Azure) lists no model from either family; its list has only Opus, Sonnet, and Haiku models.

On the Anthropic-hosted option, the Messages API supports adaptive thinking with Claude Fable 5.2, 5.1, and 5, and with Claude Mythos 5.2, 5.1, and 5. Adaptive thinking is the mode in which Claude determines per request whether to think and for how long.